`mcpToolTimeoutSec`, a Claude Desktop managed configuration key measured in seconds, capped shell commands in Chat and Cowork under new rules from v6.6395.0 (2026-11-17). A command could run for up to 600 seconds, or for the key's value if that was set and lower. Before that release, a shell command stopped after about 3 minutes when the key was unset.